A freelance accountant asks Claude Code to check a tax software vendor's pricing page. The summary mentions the monthly plans but says nothing about the annual discount she saw there yesterday, and she suspects the page failed to load.

Often the page loaded fine. Claude Code reads web pages with its WebFetch tool, and for most pages Claude doesn't see the full text. It asks a question about the page, a separate model call reads the page, and Claude gets back an answer. Anything on the page that Claude didn't ask about can be missing from its reply.

To check, she presses `Ctrl+O` in the terminal. That shows the question Claude asked and the answer it received. If the question was only about monthly prices, the missing discount is explained, and she can ask Claude to fetch the page again and look for annual pricing.